**Q: My HTTP MCP server rejects unauthenticated calls with a 401. How do I tell clients which permissions to ask for?**

Put them in the challenge. The Model Context Protocol (MCP) authorization specification (version 2026-07-28) says an MCP server SHOULD include a `scope` parameter in the `WWW-Authenticate` header, as defined in RFC 6750 Section 3. The parameter names the OAuth scopes (permissions) required to access the resource:

```http
HTTP/1.1 401 Unauthorized
WWW-Authenticate: Bearer resource_metadata="https://mcp.example.com/.well-known/oauth-protected-resource",
                         scope="files:read"
```

A client that reads this header knows immediately which scopes to request during authorization. The practice follows the principle of least privilege and prevents clients from requesting excessive permissions.